**A claimed item failed for a session that uses memory stores**

When a self-hosted Claude Managed Agents (beta) worker logs `the work item carried no sessions token` and fails the item, it has refused to run a session without the memory stores attached to it. That refusal applies to any `EnvironmentWorker` with memory support enabled. What it lacked is the work item's per-session `secret`. One cause is a spawn script that did not forward `ANTHROPIC_WORK_SECRET` into the sandbox; another is that memory on self-hosted isn't enabled for the organization.